An editor at a publishing house complains to Leila, an Owner of its Claude Enterprise organization, that he is still notified whenever a colleague shares a project with him or comments on an artifact. Leila switched off Anthropic's emails to staff last month and thought that covered it.

What she turned off was **Email updates from Anthropic**, the Enterprise setting for emails about new features, tips, and occasional offers. The editor's messages are product notifications, which are separate and continue when that setting is off. They include invitations to join the organization, a colleague sharing a project, comments on an artifact, seat updates, and answers to requests a member made.

This setting can't stop any of them. To ask about turning off some product notifications, Leila needs to contact Anthropic's support team.